The Legal plugin for Claude automates five kinds of work: contract review, triage of non-disclosure agreements (NDAs), compliance workflows, legal briefings and templated responses. Each of them can be configured to an organization's playbook and risk tolerances. The marketplace listing attaches a condition to all of this, stated as "All outputs should be reviewed by licensed attorneys."